`Artifact` is a Claude Code tool that publishes an HTML file to claude.ai as an artifact, which is a private, interactive page. It requires a Pro, Max, Ultra, Team, or Enterprise plan and authentication through `/login`. You can share the published page with a public link. On Team and Enterprise plans you can also share it inside your organization, and on those two plans an Owner must enable public sharing before it can be used.